**What is the Vertex AI package called in Anthropic's C# SDK?**

*I searched for Anthropic.VertexAI and came up empty. What's the right name?*

The name is `Anthropic.Vertex`, without "AI" at the end. This is the Vertex AI provider package of the Anthropic C# SDK, one of the packages in the anthropics/anthropic-sdk-csharp workspace, where `Anthropic` is the core SDK.

While browsing that workspace you will also see `Anthropic.GoogleCloud`. That one is the Google Cloud provider and a separate package, so the two names are not interchangeable. `Anthropic.Vertex` maintains its own changelog, which holds the release notes and version history of the Vertex AI provider.